**Q: I keep seeing something called Anry in the Claude marketplace. What does it actually do?**

Anry is a plugin in the Claude marketplace, made by Flowganise Pty Ltd. It connects Claude to your website and your ads. With that connection, according to the listing, Claude can tell you three things: where you are losing customers, what each leak (each point where customers slip away) costs you, and what to change. The listing says these answers come from what actually happened. A site owner wondering why ad traffic isn't turning into sales, for example, could ask Claude through Anry where customers are being lost and how much each of those losses costs.